**Worked example: one user, from connector sign-up to website login**

Consider a project-tracking company that offers a connector in Claude with a Verified listing and has adopted Sign in with Claude, a beta feature. Anthropic has already turned on the "Continue with Claude" dialog box for the listing at the company's request, since it remains off until a developer asks.

Priya, who has no account with the company, adds the connector from a suggestion in a chat. Adding it from the listing would work the same way. A dialog box in Claude offers **Continue with Claude**, and she selects it.

The connector's authorization server, the component responsible for its login, now signs her in with Claude. Claude's approval page names the app and lists the request: an identifier for her account, plus her email address and name, which this company chose to ask for. She approves, her browser returns to the company's server, and the app gets a signed ID token containing those values. The authorization server creates her account, and she lands back in Claude with the connector connected.

The company has gained a user from inside Claude, and Priya skipped making a separate login. The next day she opens the company's website and logs in with the same Claude account. At no point did the company receive her Claude credentials, only the details she approved.

A colleague who adds the connector on a Claude mobile app, or who belongs to a Claude Enterprise organization, would not be shown the dialog box.